The marketing-claims-review skill in Anthropic's claude-for-legal repository (product-legal plugin) places security and compliance phrases among specific factual claims, meaning measurable statements a reasonable person might rely on. For "Enterprise-grade security", it asks what the phrase means, for example whether it refers to SOC 2, and warns: "Spell it out or it's a promise". For "HIPAA compliant", it looks for a BAA (business associate agreement) being available and the product actually being configured for it, and it calls the phrase a contractual promise.